**Principles of skill revision in skill-creator**

Anthropic's skill-creator skill, published in the claude-plugins-official repository on GitHub, describes skill development as a loop of drafting, testing, user review and rewriting. It calls the rewriting stage, where Claude makes the skill better from the user's feedback, "the heart of the loop". Four principles govern that stage: generalize from the feedback, keep the prompt lean, explain the why, and look for repeated work across test cases.

Generalization comes first because of a mismatch in scale. A finished skill is meant to serve very many different prompts, yet Claude and the user iterate on only a few examples. They do so for speed, since the user knows those examples thoroughly and can assess new outputs quickly. A skill that works only for them is, in skill-creator's word, "useless". When an issue is stubborn, the advice is to try different metaphors or recommend different patterns of working, which is relatively cheap, instead of adding fiddly overfitted changes or oppressively constrictive MUSTs.

Two of the principles depend on reading transcripts, the records of the test runs. To keep the prompt lean, Claude removes what isn't pulling its weight and reads the transcripts as well as the final outputs. If the skill appears to make the model waste time on unproductive work, Claude can try deleting the parts responsible and see what happens.

The same transcripts reveal repetition. If the subagents that ran the tests independently wrote similar helper scripts, for example a `create_docx.py` or a `build_chart.py` in all 3 test cases, that is a strong signal that the skill should bundle the script. Claude writes it once, places it in `scripts/` and tells the skill to use it, which saves every future invocation from reinventing it.